If software starts suggesting its own repairs around the clock, a detection engineer reasons, she could spend all day reviewing them. Doppel's self-healing loop, in which Claude proposes changes to email threat detection, is arranged so that doesn't happen. Most proposals never reach a person, because two filters come first. A separate Claude validator checks that a change generalizes beyond the example that prompted it, and the evals, Doppel's scored tests, measure whether it holds up. A human then reviews only the best candidate from each run. People remain in control of the last step: as of Anthropic's case study on Doppel, a person still reviewed, validated and deployed each fix. The model that proposes a change is never the one that approves it.